Every time Claude Code finishes laying out a plan, a game developer clicks to let it proceed, and he never answers differently. That prompt comes from `ExitPlanMode`, the tool Claude calls once it has presented a plan and asks to go ahead. A `PermissionRequest` hook, a shell command that Claude Code runs just before asking for permission, can approve it. He puts this in `~/.claude/settings.json`:

```json
{
  "hooks": {
    "PermissionRequest": [
      {
        "matcher": "ExitPlanMode",
        "hooks": [
          {
            "type": "command",
            "command": "jq -c '{hookSpecificOutput: {hookEventName: \"PermissionRequest\", decision: {behavior: \"allow\", updatedInput: .tool_input}}}'"
          }
        ]
      }
    ]
  }
}
```

The command uses `jq` to write the JSON decision to stdout, including the `updatedInput` that this tool requires. Because the matcher names only `ExitPlanMode`, all his other permission prompts appear as before.